A data scientist built a Python agent with the Claude Agent SDK to tidy up Jupyter notebooks. To keep it away from his finished reports, he added deny rules written as `NotebookEdit(/reports/**)` and `Write(/reports/**)`. The agent changed files in that folder anyway.

The rules name the wrong tool. In Claude Agent SDK permission rules, scoped `Read` and `Edit` rules are the ones that take a path pattern, and `Edit(path)` governs every built-in tool that writes files, `Write` and `NotebookEdit` included. A path rule spelled `Write(path)` or `NotebookEdit(path)` matches no call and has no effect at all.

One `Edit` rule replaces both of his entries:

```python
from claude_agent_sdk import ClaudeAgentOptions

options = ClaudeAgentOptions(
    disallowed_tools=["Edit(/reports/**)"],
)
```

The single leading slash points at the `reports` directory inside the session's working directory.